# Installing from git or linking a clone: two ways to use the Anthropic SDK for TypeScript from source

A developer who wants to use the Anthropic SDK for TypeScript (`@anthropic-ai/sdk`) from its source repository, anthropics/anthropic-sdk-typescript, has two documented options: install from git, or link to a cloned repository.

**Installing from git** takes a single command:

```sh
$ npm install git+ssh://git@github.com:anthropics/anthropic-sdk-typescript.git
```

**Linking a local copy** begins with a clone:

```sh
$ git clone https://www.github.com/anthropics/anthropic-sdk-typescript
$ cd anthropic-sdk-typescript
```

The link is then made in two halves, one command inside the clone and one inside the other package. With yarn:

```sh
$ yarn link
$ cd ../my-package
$ yarn link @anthropic-ai/sdk
```

With pnpm, both commands carry the `--global` flag:

```sh
$ pnpm link --global
$ cd ../my-package
$ pnpm link --global @anthropic-ai/sdk
```

The routes differ in what the developer handles. The git route names the repository by an SSH URL and has no separate clone step. The linking route works from a local copy and refers to the SDK by its package name.

Three package managers appear in these commands: npm for the git install, and yarn or pnpm for linking. Developing the repository itself is a narrower case. It uses `pnpm`, and although other package managers may work, they are not officially supported for development.